`SystemLanguageModel`, Apple's on-device model, can answer a turn that Claude could not serve. In Claude for Foundation Models, a beta Swift package for the OS 27 betas, a common pattern catches `LanguageModelError.rateLimited`, thrown on a rate limit (HTTP 429) or an overload (HTTP 529), and falls back to that model for the one turn. Both models use the `LanguageModelSession` API. Queuing the request or offering the user a retry are the other common responses.